# Worked example: the local Microsoft 365 connector on a GCC High tenant

An IT team runs Claude Desktop on 3P against a Microsoft 365 GCC High tenant. It has registered a separate Microsoft Entra app for the local Microsoft 365 connector, the server inside Claude Desktop that talks to Microsoft from the user's own device.

**Step 1: pick the cloud.** The `azureCloud` field decides which Microsoft Entra and Microsoft Graph hosts the connector uses. The choices are `global` (the default), `us-gov-high`, and `us-gov-dod`, so the team picks `us-gov-high`. GCC and GCC High differ here: a plain GCC tenant keeps `global`.

**Step 2: write the entry.** The team adds this object to `managedMcpServers`:

```json
{
  "name": "Microsoft 365",
  "server": "microsoft365",
  "tenantId": "DIRECTORY_TENANT_ID",
  "clientId": "APPLICATION_CLIENT_ID",
  "azureCloud": "us-gov-high"
}
```

The first four fields are mandatory. `name` must be unique, `server` accepts only `microsoft365`, `tenantId` is the Directory (tenant) ID, and `clientId` comes from the local-mode app registration. Adding `url`, `transport`, or `command` next to `server` would get the entry rejected.

**Step 3: open the matching hosts.** Devices need outbound HTTPS to `login.microsoftonline.us` for sign-in and `graph.microsoft.us` for data, which take the place of `login.microsoftonline.com` and `graph.microsoft.com`. A DoD deployment set to `us-gov-dod` would use `dod-graph.microsoft.us` as its Graph host. The tenant's SharePoint and OneDrive hosts and `*.svc.ms` are allowed too, alongside the app's base egress hosts. Microsoft 365 data needs no egress to any Anthropic host.

**Step 4: confirm on a device.** Once the configuration is deployed, a user opens the **Plugins** page in Claude Desktop, finds the connector under **From your organization**, and selects **Add** to begin signing in.